A sales operations analyst relies on a plugin that fetches data from an outside site during her chats. This week the plugin stopped making its web calls, and she also lost the option to store her own key for that site. The workspace admin wants to see what was altered.

The Compliance API feed at `GET /v1/compliance/activities` records both switches in `ClaudeOrganizationSettingsUpdated` activities, as entries in `updates`:

| `type` | Organization setting it logs |
|---|---|
| `plugin_listed_web_requests_enabled` | "Allow plugin-listed web requests", which permits plugins to make the web requests they list |
| `member_chat_api_keys_enabled` | Whether members may save their own API keys for sites that plugins use in their chats |

The admin should check each type separately, since they are distinct settings. Comparing `previous_value` with `current_value` reveals the direction of the change, though both are optional and may be null.